An administrator named Ruth supports developers who use Claude Code on Bedrock. They pick models by short names such as `sonnet`, and she wants to decide which model those short names stand for instead of sending everyone a full model identifier to paste.

The short names are model aliases, and Claude Code 1.0.88 (August 22, 2025) introduced two variables for controlling them: `ANTHROPIC_DEFAULT_SONNET_MODEL` and `ANTHROPIC_DEFAULT_OPUS_MODEL`. Together they control the aliases `opusplan`, `opus` and `sonnet`, so Ruth sets these variables to the models her team should get.

That release also updated the Bedrock default Sonnet model to Sonnet 4. The default changed again in version 2.0.8 (October 4, 2025), which updated it to `global.anthropic.claude-sonnet-4-5-20250929-v1:0`.